**Any business results or usage numbers for Jumpcut's ScriptSense?**

Anthropic's case study on Jumpcut gives a few. It says the improved quality of the script coverage generated with Claude allowed Jumpcut to close several key enterprise deals. At the time of the case study, users at 200+ companies were using ScriptSense, Jumpcut's screenplay analysis tool, and had saved 35,000+ hours of script reading. It also quotes a creative executive at a leading production company: "ScriptSense gives me a superpower — it helps me kiss all the toads to find the diamond in the rough".